# Troubleshooting after an update to Claude Code 2.1.345

Each symptom below is paired with the change behind it and what to do.

**Java tools lose the network.** From 2.1.345, the sandbox looks for the package `@anthropic-ai/sandbox-runtime` on your PATH. Reinstall that package with `--prefix ~/.npm-global`.

**Commands are restricted, or Claude Code won't start.** Check the managed `sandbox` settings for an invalid value. Such values are no longer ignored, and they can restrict commands or stop startup. The 2.1.345 changelog marks this as breaking and dates it back to 2.1.283. This command lists most such values, though not necessarily all of them:

```bash
claude doctor
```

**`claude login` or `claude logout` doesn't start a session.** That is intended. Both now point you to these commands:

```bash
claude auth login
claude auth logout
```

**Sessions or plugin installs fail on a self-hosted runner.** What Claude Code passes to git has changed, and the change is breaking. A custom `git` script that stands in git's place can cause these failures if it blocks what it doesn't know.

**A commit from a self-hosted runner undid a teammate's work.** This can happen in a resumed session on a kept disk when the runner uses `--push-outcome-on-release`, because old copies of files remain there. Give every session a new disk.

**You want to see what else changed.** Run `/changelog`, which shows what's new since your last update and can be searched. It is the new name for `/release-notes`, and the old name still works.